**Working out when a customer's refreshed tokens expire**

To know when each linked customer's tokens run out, a back end using Claude Platform Linked billing (a Claude Platform OAuth beta feature) stores two Unix timestamps. Anthropic's Python sample reads the clock first, with `issued_at = int(time.time())`, and only then sends the refresh. When the answer is `200`, the body supplies a replacement `access_token` and `refresh_token` along with a lifetime for each. The access token's `expires_at` comes from `expires_in`, and the refresh token's `refresh_expires_at` comes from `refresh_token_expires_in`.

```python
expires_at = issued_at + body["expires_in"]                        # Unix seconds
refresh_expires_at = issued_at + body["refresh_token_expires_in"]  # Unix seconds
```